**The `agent.message` event in Claude Managed Agents**

`agent.message` is the event type that carries the agent's text on a session's event stream. In the Python SDK (`beta` namespace), the event has a `content` list of blocks. Each block has a `type`, and those whose `type` is `"text"` hold the words in `block.text`.

```python
with client.beta.sessions.events.stream(session_id=session.id) as stream:
    for event in stream:
        if event.type == "agent.message":
            for block in event.content:
                if block.type == "text":
                    print(block.text, end="", flush=True)
```